**Q: So a self-hosted environment in Claude Managed Agents is basically a template describing my sandbox, right?**

No. In the self-hosted sandbox poller demos in Anthropic's claude-quickstarts repository, a self-hosted environment is a work queue rather than a sandbox template. It is declared in `environments/self-hosted.yaml`:

```yaml
config: {type: self_hosted}
```

A process on your host polls that queue using the environment key, a credential minted in the Console for that environment. Each session the host claims then runs in its own short-lived sandbox. All four poller demos (`docker/`, `docker-memory/`, `archil/` and `openshell/`) have this shape. What changes between them is the sandbox itself: a plain Docker container, an Archil persistent sandbox, or an NVIDIA OpenShell sandbox.